**Which region does my Ruby app use when I give the Bedrock client none?**

*It works on my laptop, and I'd like to know why before deploying it.*

With no arguments, `Anthropic::BedrockClient.new` resolves the region from the `AWS_REGION` environment variable. Pass `aws_region:` to fix it in code:

```ruby
require "anthropic"

client = Anthropic::BedrockClient.new(aws_region: "us-west-2")

message = client.messages.create(
  model: "us.anthropic.claude-opus-4-6-v1",
  max_tokens: 256,
  messages: [{role: "user", content: "Hello, world"}]
)
```

On Amazon Bedrock's `bedrock-runtime`, that `us.` ID selects Claude's US regional endpoint and needs a region the prefix covers, while `"global.anthropic.claude-opus-4-6-v1"` selects global cross-region inference. Before deploying, pin the SDK version. The latest one sends API version `2026-10-21` by default, and models numbered 4.6 or lower can return a 400 error for it on Bedrock.